**Code review: the HTTP layer of a stateless MCP server for Claude**

This review covers the second half of `server.mjs`, the single JavaScript file in Claude's MCP server quickstart, built on the MCP TypeScript SDK. `buildServer()` is the file's own function, which returns an `McpServer` with the `roll_dice` tool registered.

```js
import { StreamableHTTPServerTransport } from '@modelcontextprotocol/sdk/server/streamableHttp.js';
import { createMcpExpressApp } from '@modelcontextprotocol/sdk/server/express.js';

const app = createMcpExpressApp();
app.post('/mcp', async (req, res) => {
  const server = buildServer();
  const transport = new StreamableHTTPServerTransport({ sessionIdGenerator: undefined });
  res.on('close', () => { transport.close(); server.close(); });
  await server.connect(transport);
  await transport.handleRequest(req, res, req.body);
});
const notAllowed = (req, res) => res.status(405).json({ jsonrpc: '2.0', error: { code: -32000, message: 'Method not allowed.' }, id: null });
app.get('/mcp', notAllowed);
app.delete('/mcp', notAllowed);

const PORT = Number(process.env.PORT ?? 3000);
app.listen(PORT, '127.0.0.1', (err) => {
  if (err) { console.error(`failed to listen on ${PORT}: ${err.message}`); process.exit(1); }
  console.log(`quickstart-server listening on http://localhost:${PORT}/mcp`);
});
```

**App creation.** A reviewer might look for an Express install and a JSON parser. Neither needs adding, because the SDK depends on Express and `createMcpExpressApp()` includes JSON parsing and localhost protection.

**Per-request construction.** Building a new server and transport inside the route is deliberate. Under Streamable HTTP one POST carries one MCP request, and `sessionIdGenerator: undefined` means there are no sessions. This is the simplest design, and a tool like `roll_dice` needs nothing more.

**Order of operations.** The route registers cleanup for both objects on the response's `close` event, connects the server to the transport, and only then hands over the request and its body.

**Other methods.** GET and DELETE on `/mcp` receive HTTP 405 with JSON-RPC error code -32000.

**The `err` check.** Keep it. Express 5 does not throw when a port is taken; it passes the failure to the `listen` callback, which prints the reason and exits. The server binds to `127.0.0.1` on `PORT`, or 3000 when that variable is unset.